Penetration testing that fuses autonomous AI with human-in-the-loop analysis comes from Sara (Synack Autonomous Red Agent), which enhances Synack's Penetration Testing as a Service (PTaaS) platform. Insight into nation-state risks and competitive threats is the purpose of the AI-driven Strategic Intelligence Platform from Strider. Protection of iOS and Android devices against ransomware, credential theft, smishing, malicious apps and fileless malware is the mobile EDR offering of iVerify. All three are tagged Cybersecurity in "Powered by Claude", Anthropic's curated list of businesses that use Claude.